**A rogue proxy that Anthropic would trust**

What would an outsider need in order to stand up a proxy that Anthropic accepts as your Claude Enterprise MCP tunnel and see the requests your organization sends? Two things from your tunnel stack: its connect token and the private key of one of its certificates. Because that pair lets someone else pose as the tunnel, the remedy is to shut the affected tunnel down and put a replacement in its place. That procedure is the compromise response.